**Questions developers ask about rosters in Claude Managed Agents**

*What is a roster, and how small can it be?*
In Claude Managed Agents (beta, header `managed-agents-2026-04-01`), a coordinator agent can delegate work to other agents within one session, and the roster lists who it may delegate to. The smallest roster worth having holds one entry, `{"type": "self"}`, inside the agent's `multiagent` block. Begin there, and add cheaper workers afterward.

*What does the coordinator get from listing itself?*
It can spin off copies of itself, give each a self-contained sub-task, and merge the reports that come back. A copy carries the coordinator's model, system prompt and tools.

*Can a copy spawn more copies?*
No. A copy lacks the ability to delegate further, so the coordinator stays the one agent handing out work.

*If I list a different agent, does it take on the coordinator's settings?*
It doesn't. A roster entry merely points at another agent. That worker keeps its own `model`, `system` and `tools`.

*Whose prices apply to the worker's tokens?*
The worker's. Its usage is billed at the rates of the model it runs on, not at the coordinator's rates.

*Which model suits a low-cost worker?*
Claude Haiku 5.5 is the usual pick among smaller current-generation models. Choose Claude Sonnet 5.6 when the delegated job calls for more judgment.

*Should every agent have a roster?*
No. A roster fits work that breaks into independent pieces, such as several sources to research or many files to process. An agent that answers one question at a time should work out each answer itself, without extra solvers, checkers or voters redoing the same answer, because each extra pass multiplies the cost of every answer.